**Choosing a model in a non-interactive Claude Code run**

A Claude Code run started with `-p` can switch models and leave the user's saved default untouched. The way to do it is the `/model` command followed by a model argument; under `-p`, that choice is never stored as the default for new sessions. Versions of Claude Code earlier than v2.1.205 don't support this use of `/model`.